# Anatomy of a STDIO server in the MCP Kotlin SDK

A Model Context Protocol (MCP) server offers capabilities to clients. One such capability is tools, which are functions that an LLM can call with user approval. The quickstart weather server, written with the MCP Kotlin SDK, starts up through one function:

```kotlin
fun runMcpServer() {
    val server = Server(
        Implementation(
            name = "weather",
            version = "1.0.0",
        ),
        ServerOptions(
            capabilities = ServerCapabilities(tools = ServerCapabilities.Tools(listChanged = true)),
        ),
    )

    // register tools on server here

    val transport = StdioServerTransport(
        System.`in`.asInput(),
        System.out.asSink().buffered(),
    )

    runBlocking {
        val session = server.createSession(transport)
        val done = Job()
        session.onClose {
            done.complete()
        }
        done.join()
    }
}
```

The function has three stages, and their order is worth remembering.

First comes the instance. `Server` takes an `Implementation`, which holds the name `weather` and the version `1.0.0`, and a `ServerOptions`, which declares the tools capability with `listChanged = true`. The weather server registers its tools immediately afterward, before any transport exists.

Second is the transport, the channel that carries messages. `StdioServerTransport` receives two arguments: standard input, converted with `asInput()`, and standard output, converted with `asSink().buffered()`.

The last stage is the session. Inside `runBlocking`, `server.createSession(transport)` connects the server to the transport. A `Job` named `done` acts as a signal: the `onClose` callback completes it, and `done.join()` waits for it, so the server keeps running until the session closes.

To read this function alongside the finished tools, open `samples/weather-stdio-server` in the `modelcontextprotocol/kotlin-sdk` repository on GitHub, which holds the complete code.